Remote Control is the prerequisite for using Claude Code cross-session messaging beyond the local computer. Claude can find your cloud sessions and your sessions on other machines only from a session that is connected to Remote Control. Connecting requires a claude.ai sign-in along with the other Remote Control requirements, so a session authenticated by API key or through a cloud provider is limited to same-machine messaging.